The verifier keys endpoint of the Access Transparency transparency log (beta, Anthropic's Compliance API) returns the public keys that sign checkpoints, the signed statements committing to the log's entries. During a planned key rotation, the new key is added to the returned list before it starts signing, and earlier keys stay listed. Checkpoints that an organization already holds therefore keep verifying.